**We still run `claude-sonnet-4-6` and `claude-haiku-4-5-20251001` in places. Is an upgrade required before using Agent Skills?**

No upgrade is needed, as both models support Agent Skills. The supported models in the Opus, Sonnet, and Haiku families are:

- **Opus:** `claude-opus-5-6`, `claude-opus-5-5`, `claude-opus-5`, `claude-opus-4-8`, `claude-opus-4-7`, `claude-opus-4-6`, `claude-opus-4-5-20251101`
- **Sonnet:** `claude-sonnet-5-6`, `claude-sonnet-5-5`, `claude-sonnet-5`, `claude-sonnet-4-6`
- **Haiku:** `claude-haiku-5-5`, `claude-haiku-4-5-20251001`

Two of these IDs carry a date suffix, `claude-opus-4-5-20251101` and `claude-haiku-4-5-20251001`, so copy them in full. Several Fable and Mythos models support Agent Skills as well.